**Q: Anthropic Python SDK. One helper that takes strings, block lists or a whole response. How?**

Import the SDK's `Message` type and test for it. When the argument is a full `Message` object, store its `content`. Anything else, whether a string or a list of blocks, is stored unchanged.

```python
from anthropic.types import Message

def add_user_message(messages, message):
    messages.append({
        "role": "user",
        "content": message.content if isinstance(message, Message) else message
    })

def add_assistant_message(messages, message):
    messages.append({
        "role": "assistant",
        "content": message.content if isinstance(message, Message) else message
    })
```

Only the `"role"` value differs between the two functions. In a Claude API tool-use loop, this lets you hand Claude's response directly to `add_assistant_message` and a list of tool result blocks to `add_user_message`.